**I want Claude to know about a function of mine that takes a location and, optionally, a temperature unit. How do I describe those arguments?**

Put a tool definition in the `tools` array of your Claude Messages API request (`POST /v1/messages`). A tool can be defined with a `name` and an `input_schema`. The schema has `"type": "object"`, a `properties` object where each argument gets a `type` and `description`, and a `required` list. The beta API reference example matches your case:

```json
"tools": [{
  "input_schema": {
    "type": "object",
    "properties": {
      "location": {
        "description": "The city and state, e.g. San Francisco, CA",
        "type": "string"
      },
      "unit": {
        "description": "Unit for the output - one of (celsius, fahrenheit)",
        "type": "string"
      }
    },
    "required": ["location"]
  },
  "name": "name"
}]
```

`unit` is optional because `required` lists only `location`.